Pacific Community Ventures (PCV) is a nonprofit, mission-driven community lender in North America. A Claude customer case study on claude.com profiles it, listing its company size as small and its industry as Beneficial Deployments. PCV backs small business owners who can't access capital or quality mentorship from traditional banks. Its goal in doing so is to create good jobs in the communities it serves.